Checking the wiring is the first response when an eval of a Claude-powered app comes back as though a mechanism had no effect. The mechanism might be a memory store the agent writes to or a tool it is supposed to call. Wiring means whether that component is really connected along the path the eval exercises. Only after the connection is confirmed is it reasonable to consider the conclusion that the model can't do the task.